At a weekend hackathon, Obinna has a few hours to get browsers in a Zoom Video SDK session passing custom data to each other. He wants the startup steps in an order known to work.

The feature is called the command channel. The Zoom plugin in Anthropic's knowledge-work-plugins repository has a working Web example whose sequence, condensed, is this:

```javascript
import ZoomVideo from '@zoom/videosdk';

const client = ZoomVideo.createClient();
await client.init('en-US', 'Global', { patchJsMedia: true });
await client.join(topic, jwt, userName);
const cmdClient = client.getCommandClient();
client.on('command-channel-status', (status) => { /* ... */ });
client.on('command-channel-message', (payload) => { /* ... */ });
```

Obinna imports the package, creates the client, initializes it and joins the session. Only then does he get the command client and add two listeners, one for connection status and one for incoming commands. The last steps follow the join because the channel is not active until a session has been joined.